**Our test suite for the Claude API needs a fixture for the "prefill rejected" failure. What exactly comes back, and from which models?**

Prefilling means ending the conversation with an assistant message that the model is expected to continue. Claude 4.6 and later models don't support it, and neither does Claude Mythos Preview. A request to any of these models with a prefilled last assistant message gets HTTP 400, with `"type": "error"` at the top of the body and `invalid_request_error` as the `error.type`:

```json
{
  "type": "error",
  "error": {
    "type": "invalid_request_error",
    "message": "This model does not support assistant message prefill. The conversation must end with a user message."
  }
}
```

Build the fixture from that status and body.